Secrets from a removed Claude Enterprise MCP tunnel install may still be in its namespace, and a CA (certificate authority) found there is kept by setup. Check with `kubectl -n mcp-tunnel get secrets`. Should an old Secret from that install appear, choose another install name, repeat the connect token step, and remove any `tunnel-connect` Secret that the step had just added to the old namespace. Only when nothing from the earlier install remains can you ignore the `AlreadyExists` error that `kubectl` gives for the namespace.